**When everything in the window is growing**

Some agents accumulate tokens everywhere at once: in what the user writes, in the assistant's replies, in tool calls and in their results. Handling all of that takes an operation that folds the entire transcript, previous summaries of this kind included, into a single summary. On the Claude API that operation is compaction, a beta feature. Information is lost in the process on purpose, so a detail that looked minor when summarized can turn out to be critical afterward, particularly if the compaction was overly aggressive.